**Total beginner here: my `MyDesktop` class is done in TypeScript. How do I get Claude to start using it?**

Pass it to the tool runner. `MyDesktop` extends the Anthropic TypeScript SDK's beta `BetaAbstractComputerToolset20260801`. If it implements `type` and `key`, construct it with a `confirm` callback, which is required unless `configs` turns those tools off. Then loop with `for await` and close it in `finally`:

```typescript
const client = new Anthropic();
const desktop = new MyDesktop(display, {
  confirm: (ctx) => askUser(`Allow the "${ctx.member}" tool?`)
});
try {
  const runner = client.beta.messages.toolRunner({
    model: "claude-opus-5-6",
    max_tokens: 1024,
    tools: [desktop],
    messages: [{ role: "user", content: "Open the text editor and type a greeting." }]
  });
  for await (const message of runner) {
    console.log(message);
  }
} finally {
  await desktop.close();
}
```

`display` and `askUser` are your own code. This `confirm` asks a person before every call. Read the computer toolset's safety steps before running against anything but a throwaway machine.